**Does Anthropic open my files when Claude edits them?**

*When Claude asks to change a file with the text editor tool, does that write happen on Anthropic's servers? And how is the tool classified for data handling?*

The write happens on your side. The text editor tool is a client-side tool: Claude issues a command such as `view` or `str_replace`, your application carries it out in your own environment, and you send the outcome back in a `tool_result` block.

For data handling, requests to `/v1/messages` that include the `text_editor` tool have two statuses. They are eligible for HIPAA readiness. They are also eligible for zero data retention, with one condition: restrictions apply to Covered Models, so check whether the model you call belongs to that group.